"Build a campaign brief" is a Claude Academy use case for marketing work in Claude Cowork. It takes about 10 minutes and starts from rough strategy notes. Claude turns those notes into a formatted campaign brief covering objective, audience, key message, channel plan, timeline, and success metrics, then builds a short deck from the brief for walking the team through the campaign at kickoff.